A developer of a car repair assistant marked a lengthy service manual for reuse across requests to Claude Opus 5.6. She has been timing responses with a stopwatch function to guess whether the reuse is happening, and the timings are too noisy to settle it.

The Claude API reports prompt caching activity in each response. In the Anthropic PHP SDK, two properties on `$message->usage` carry it: `cacheCreationInputTokens` for input tokens written to the cache and `cacheReadInputTokens` for input tokens read from it.

```php
$message = $client->messages->create(
    model: 'claude-opus-5-6',
    maxTokens: 16000,
    system: [
        ['type' => 'text', 'text' => $manual, 'cacheControl' => ['type' => 'ephemeral']],
    ],
    messages: [['role' => 'user', 'content' => $question]],
);

echo $message->usage->cacheCreationInputTokens;
echo $message->usage->cacheReadInputTokens;
```

She can log both values over consecutive requests. Tokens counted in `cacheReadInputTokens` show a cache hit.